**A colleague wants our plan to promise that routing tickets with Claude will double what each support agent closes and halve costs. Are those sensible goals?**

Both sit far above the common benchmarks. For agent productivity, aim for a 10–20 percent improvement after implementing a new routing system. Track it as tickets resolved per agent per day or per hour.

For cost per ticket, which is the average cost to resolve each support ticket, benchmarks vary widely. Many organizations aim for a 10–15 percent reduction after implementing an improved routing system, and efficient routing should help lower that cost over time. These criteria can be useful whether or not an LLM does the routing.